# Deleting a memory store in the Claude API

The Claude API removes a memory store through one beta endpoint:

```
DELETE /v1/memory_stores/{memory_store_id}
```

A memory store is the container for memories and their memory versions, and deletion covers all of it. When the store is deleted, every memory and every memory version in it is deleted too. The operation can't be undone, so the choice of which store to delete has to be right before the request is sent.

That choice is expressed in the endpoint's only path parameter, `memory_store_id`. It is a string holding the ID of the store to delete, and such IDs have the form `memstore_...`.

The reply is a confirmation object named `BetaManagedAgentsDeletedMemoryStore`, which states that a `memory_store` was deleted. It has three fields:

| Field | Content |
|---|---|
| `type` | The value `"memory_store_deleted"` |
| `memory_store_id` | The `memstore_...` identifier of the deleted store |
| `id` | The same identifier; deprecated in favor of `memory_store_id` |

The name `memory_store_id` therefore appears on both sides of the exchange. In the request path it selects the store to remove. In the response it names the store that is now gone: that store, along with all its memories and versions, is no longer retrievable. The `type` field labels the object as a deletion confirmation.